A customer-support tool has an agent that parses attachments emailed by strangers and summarizes them with local scripts. The developer is tempted to allow full internet access to avoid surprises.

For self-hosted Claude Managed Agents on Kubernetes, pick the narrowest `egress.mode` in `cma-values.yaml` in which the agent's commands work. A prompt injection, such as instructions hidden in an attachment, can make an agent send data to any address that its sandbox pod can reach.

- `closed` suits commands that need no network. `pip install` and `curl` to a website fail in it.
- `gateway` suits commands that need only certain hosts.
- `publicInternet` is for commands that need the whole internet, and only for agents handling neither sensitive data nor untrusted content.

Strangers' attachments are untrusted content, so `publicInternet` is out. Purely local scripts point to `closed`; a required package host would point to `gateway`.